`inferenceBedrockSsoAccountId` is a string key in Claude Desktop on 3P (third-party inference) with Amazon Bedrock, available since version 1.6259.0. It holds the 12-digit AWS account ID that is assigned to users in IAM Identity Center, for example `123456789012`. The key is one of the four SSO settings for in-app AWS sign-in, and it corresponds to the **AWS SSO account ID** field in the **Bedrock credentials** card.